"PayPal says I made this sale, so why isn't the money in my account?" asks a vintage furniture seller while closing his books. One large order appears in his PayPal history but nowhere on his bank statement.

The status code on the transaction may explain it. The settlements reference in the month-end-prep skill of Anthropic's Small Business plugin says to use only PayPal transactions whose `transaction_info.transaction_status` is `S` (Success) or `P` (Pending). A transaction in status `F`, Funds on Hold, has not been deposited yet, so no bank entry exists to match it. The reference says to note held transactions separately because they will appear in next month's settlement. If the seller's order shows `F`, it goes on that separate list and gets picked up in next month's reconciliation.